**My understanding is that Zoom AI Companion only helps during and after a call. Nothing beforehand, correct?**

That's mistaken, because Zoom AI Companion, Zoom's AI assistant, also has a Meeting Prep feature for work ahead of a call. Anthropic's case study on Zoom explains that Claude analyzes previous communications and uses them to help craft agendas and pose questions for future meetings. The case study says Meeting Prep enhances meeting productivity and could potentially reduce the overall time spent in meetings, a concern highlighted in a Morning Consult survey that Zoom commissioned. That time reduction is framed as a possibility, and no measured figure is attached to it.